**Writing an HTTP wrapper for the Claude Tag API. Should it allow every method for every organization?**

No. An organization with a restricted compliance configuration can send only `GET` and `DELETE` requests to the Claude Tag API, the beta interface for changing and auditing the settings of Claude Tag (Claude working as a teammate in Slack). Zero data retention is one example of such a configuration, so the limit covers more than that single case.

Have the wrapper hold those organizations to the two permitted methods. Treat the `DELETE` allowance with care, because removing a channel from Claude Tag deletes its sessions and memory and can't be undone. In every case the organization must be on Claude Enterprise, and each request needs the `experimental-claude-tag-2026-10-21` beta header.